**New to PR filters on Claude Code scheduled tasks. Could you show a few realistic setups?**

Here are three for the GitHub trigger of a Claude Code cloud scheduled task, a research preview feature that starts a cloud session when a matching repository event occurs:

- **Auth module review**: base branch is `main` and head branch contains `auth-provider`. Authentication PRs go to a focused reviewer. Both conditions must match, since filters on a trigger always apply together.
- **Drafts only**: is draft is `true`. The task runs while the PR is still a draft.
- **Label-gated backport**: labels include `needs-backport`. A task that ports changes to another branch triggers only when a maintainer tags the PR.

Each condition is a field (branch, draft state, labels) paired with an operator and a value.